A warehouse scheduling assistant runs on Claude Haiku 5.5 and falls back to Claude Haiku 4.5 when a call fails. The developer worries that the older model will reject the newer model's reasoning, so he starts writing a filter to strip it out of the history before each fallback request.

He can skip the filter. Claude Haiku 4.5 can't read the thinking blocks that Claude Haiku 5.5 produces, meaning the content blocks that hold its reasoning. The Messages API deals with this by dropping those blocks from requests to Claude Haiku 4.5, and it returns no error when it does so.

The fallback code should keep sending the whole conversation history to `claude-haiku-4-5`. What he needs to plan for is that Claude Haiku 4.5 continues the scheduling conversation without the reasoning Claude Haiku 5.5 did earlier.